The team behind a camping gear store is preparing a Claude chatbot for warranty questions. Their worry is a confident answer that states a coverage period found nowhere in the warranty documents, or one that contradicts the returns policy.

Two accuracy guardrails for Claude support chatbots address this. The first is reducing hallucination, here meaning claims unsupported by the provided information. The developer implements fact-checking mechanisms and citations so that responses are grounded in the material supplied. An answer about tent coverage would then point to the warranty text behind it. Anthropic's cookbook covers citations at https://platform.claude.com/cookbook/misc-using-citations.

The second is cross-checking information: verifying that the agent's responses agree with company policies and known facts. For this store, that means comparing what the chatbot says about returns with the actual returns policy.